A bike-share operator's build pipeline posts a summary to team chat after each infrastructure run. The operator keeps its own Amazon S3 bucket for a Claude-powered support tool, and the tool's vendor wants to know which values that summary can include.

On Claude Platform, the Terraform setup file for a customer-held bucket with Enterprise Frontier Safeguards (EFS) ends with eleven outputs:

- Seven role ARNs: `IngestRoleArn`, `ReadRoleArn`, `MaintenanceRoleArn`, `MediaErasureRoleArn`, `VerifyRoleArn`, `TranscriptsRoleArn` and `ReviewRoleArn`.
- Four others: `BucketName`, `BucketRegion` (the region of the bucket and key), `KeyArn` (the KMS key that encrypts the bucket) and `TemplateVersion`.

Each is declared like this one:

```hcl
output "TemplateVersion" {
  description = "The version of this file."
  value       = local.template_version
}
```

This list comes from the published copy, which is for review only. The operator runs only the file from the **Connect storage** dialog box.